After a fundraising push, Tomasz at an animal shelter has questions about the shortened donation link he shared. How many people clicked? Where were they? Were they on phones? Which sites sent them?

Seven link analytics tools in the Bitly plugin for Claude have names that match these questions. For overall numbers there are `link_metrics` and `link_clicks_summary`. Geography appears as `link_countries` and `link_cities`. The phone question points to `link_devices`. For where visitors came from, the plugin lists both `link_referrers` and `link_referring_domains`.

Analytics is one of the areas that the Bitly plugin's Claude marketplace listing names, alongside link creation and organizational management. Because the plugin lets users track Bitly links directly from Claude, Tomasz can look into his donation link there without switching to another application.